The `async_tools` parameter in Claude Managed Agents controls whether a session uses async tools, the beta feature that lets the agent work and answer messages while tool calls run. It is set at the moment the session is created, and it applies to that one session. The value that turns the feature on is an object whose `type` is `enabled`:

```json
"async_tools": {"type": "enabled"}
```